**I manage my dotfiles by hand. What exactly goes in my Claude Code settings file to switch to stable while staying on my current version?**

Run `claude --version` in your shell and note the number at the beginning of the output. Put that number in `minimumVersion`, the floor below which updates won't install, and set `autoUpdatesChannel` to `"stable"` in the same edit. For a native installation on 2.1.323, `~/.claude/settings.json` would look like this:

```json
{
  "autoUpdatesChannel": "stable",
  "minimumVersion": "2.1.323"
}
```

With this file, Claude Code remains on 2.1.323 until the stable channel offers something newer.